A Claude Tag Bundle is a named set of access that Claude can use in a Slack channel or workspace. Connectors and repositories are examples of what that access includes. The term belongs to Claude Tag, which is Claude working as a teammate in Slack. Both names appear in the Claude Tag API, whose scopes an Enterprise Admin API key can hold.